The iMessage plugin for Claude Code includes built-in access control, so the user decides who can reach the assistant over iMessage. It offers three approaches. The user can allowlist specific contacts, identifying each one by phone number or Apple ID. The user can rely on code-based pairing to approve people. Or the user can restrict access to self-chat only, which means the conversation the user has with themselves.